To archive one thread of a session on Claude Models on Google Cloud (Anthropic managed), a caller sends `POST /v1/sessions/{session_id}/threads/{thread_id}/archive`. The IAM check for that request is identical to the one for archiving the session itself with `POST /v1/sessions/{session_id}/archive`. In both cases the caller must hold `sessions.archive`, which comes with the Claude User (`roles/claude.user`) and Claude Admin (`roles/claude.admin`) roles.